**Anthropic Support for the Anthropic managed service on Google Cloud**

Anthropic Support handles Claude itself for users of Claude Models on Google Cloud (Anthropic managed), the service where Anthropic operates the Claude API and Google Cloud handles access. Its scope includes models and API errors. It is also the contact for rate limits on this service, even though sign-in uses Google credentials and billing goes through Google Cloud Marketplace.